**Recognizing a research preview MCP tunnel**

One way to tell that an MCP tunnel in Claude Enterprise comes from the research preview is to look at what its page in claude.ai leaves out. An Owner who expects to find connect tokens there sees no such area. A tunnel in that state needs the upgrade from research preview. The missing element is the section titled **Connect tokens**.